When a cloud workload fails, its logs, events, metrics, and traces are the material used to diagnose the problem, and the follow-up can be a restart, a rollback, or a promotion of the workload. The Claude marketplace listing for Control Plane attributes this sequence, diagnosis first and action second, to the Control Plane plugin.